**Q: What credentials does Google group lookup need on the Claude apps gateway? Just a service-account key?**

It needs the key plus an administrator to impersonate. The `oidc.google_groups` block, which lets the Claude apps gateway look up a signed-in user's groups through the Google Workspace Admin SDK Directory API, takes two fields.

Point `service_account_json_path` at a service-account key file. That service account must have domain-wide delegation on the scope `https://www.googleapis.com/auth/admin.directory.group.readonly`.

Set `admin_email` to a Workspace administrator whom the service account impersonates. The Directory API requires a real admin subject, so this has to be an actual administrator.

```yaml
oidc:
  google_groups:
    service_account_json_path: /etc/gateway/google-sa.json
    admin_email: admin@example.com
```